**URL mode elicitation is not MCP authorization**

URL mode elicitation, in version 2026-07-28 of the Model Context Protocol (MCP) specification, serves a server that needs to obtain sensitive information or third-party authorization on behalf of the user, and it works by directing the user to an external URL. It does not authorize the MCP client's access to the MCP server. A separate mechanism, MCP authorization, covers that access.